**Our sync script re-applies environment settings regularly. Will that flood our webhook endpoint? And do work items send anything?**

No flood, provided nothing changes. In Claude Managed Agents (beta), `environment.updated` fires only when at least one field changed; a no-op update emits nothing. Archiving an environment that is already archived is silent too. Work items belonging to an environment emit no webhook events.

The environment webhooks are `environment.created`, `environment.updated`, `environment.archived` and `environment.deleted`. One detail on the last: it fires even when the environment you delete had already been archived. No object remains to fetch after that, so treat the event as final.